An administrator of a Claude Enterprise organization may want to know which people a member's own plugin has been shared with. Sending `GET /v1/organizations/plugins/{plugin_id}/shares` with that plugin's ID gives the answer. The call can only read this information and cannot alter it, because it belongs to the read-only shares resource of the Plugins API.